One image block can succeed when a Claude message is created and then fail when the same request is measured. This happens if the block's source is `url` or `file`: the Messages API takes those sources, while counting them yields `invalid_request_error`. PDFs in `document` blocks follow the same rule. The fix is to encode the image or PDF and send it with a `base64` source, the only form that Claude's token counting endpoint, `messages/count_tokens`, supports for these inputs.